# Troubleshooting Linked Cloud Accounts in Anthropic's Verification Portal

Linked cloud accounts are AWS accounts, Google Cloud projects, and Azure subscriptions that an organization has proved it administers, so that its Anthropic programs can apply there. They are managed in the Verification Portal, where organizations request those programs.

**The portal says "Account limit reached".** By default, you can link 10 accounts on each cloud. If your organization is linked together with other organizations in the portal, all of you draw on the same limit, so their accounts count too.

**The account is already linked to a different organization.** A cloud account can be linked to one organization at a time. You can't change that yourself, because only Anthropic can unlink an account or move it to another organization.

**There is no Refresh button.** On the **Linked accounts** page, **Refresh** verifies an account again and links its new Claude Platform organization to yours. The button appears only for an AWS account or Google Cloud project that was linked with the "Link a cloud account" setup steps.

**The account is linked, but Cyber Verification Program access isn't working.** Check these points:

- Your organization must be approved for the program.
- The platform must offer the program, which the Claude Help Center's list of platforms will confirm.
- For an AWS account or Google Cloud project, the access levels must be turned on under **Access on linked accounts** on the program's page. The portal can request billing details first.
- A recent change may not have reached the account yet.
- If you also use Enterprise Frontier Safeguards (EFS), the steps differ on some platforms.